To speed things up, a backend engineer at a real estate firm pointed two background services at the same broker's queue of triggers. The assistant then updated one listing twice, with the second pass overwriting the first. He also wonders what to do when something new arrives while work is underway.

Anthropic's November 13, 2026 guide "Building always-on agents" says that an event inbox, the durable list of events that start an agent's runs, should have only one active worker at a time. This prevents two runs from duplicating work or overwriting each other. For an event that shows up mid-run, the guide gives three options: push it to the next run, fold it into the current run, or interrupt and restart. If he needs more parallelism, the guide's route is to split the per-user inbox further.